**Allowing all delegation, or none, for a Claude Code agent**

Whether a Claude Code agent can hand work to subagents through the Agent tool depends on its `tools` list. For an agent that can't spawn built-in or custom subagents this way, write a list that omits the tool:

```yaml
tools: Read, Bash
```

For an agent that may spawn every type of subagent freely, include the tool's name with no parentheses and no type names after it:

```yaml
tools: Agent, Read, Bash
```